**Tracking tag edits on remote sessions**

A Claude Enterprise integration that polls Claude Compliance API remote sessions by `updated_at` may never notice that a user edited a tag such as a cost code. The Activity Feed is the place to follow those edits, under the activity `ccr_session_tags_updated`. Expect only the IDs of the tag keys that changed; key text and values are never included. Nothing is recorded under that name when the session enters or leaves a project. If a chat continues in the session, watch for `claude_chat_tags_updated`, which is recorded in its place.